**My message batch isn't where I'm looking in the Console**

*Beginner question, sorry. My code created a batch and uploaded a file through the Claude API, but I don't know which workspace to open to see them.*

Files and message batches are scoped to the workspace the request ran in, and the API response tells you which one that was. Read the `anthropic-workspace-id` response header, which holds an ID such as `wrkspc_01JwQvzr7rXLA5AGx3HKfFUJ`.

Next, open the Workspaces page in the Claude Console at `platform.claude.com/settings/workspaces`, find that value in the **ID** column, and note the workspace's name. The default workspace is listed there too. Finally, go to a page such as Files (`platform.claude.com/files`) and choose that name in the workspace picker. The same route leads to a request's sessions and skills.